An esports match-recap service now has readers on every continent, and its team wants Claude Sonnet 5.6 served from wherever performance and availability are best. Years ago the company chose US-only routing, a requirement that no longer applies.

The legacy opt-out left the workspace with `allowed_inference_geos: ["us"]` and `default_inference_geo: "us"`. Enabling global routing takes two changes: add `"global"` to the allowed geos, and set `default_inference_geo` to `"global"`. The default must be one of the allowed geos, so it can't be changed alone.

In the Claude Console, open `platform.claude.com/data-controls/residency`, select the workspace, update the **Allowed** and **Default** menus under **Inference geo**, then click **Save** and **Confirm**. Missing or disabled menus can mean that the role lacks permission; an organization admin can make the change. Requests that omit `inference_geo` then use `"global"`.